**`evals/mocks/<server>/`**

`evals/mocks/<server>/` is the optional location for suite-wide MCP mocks used by `claude plugin eval` (Claude Code v2.1.269 or later).

```text
evals/mocks/<server>/
├── <tool>.md
├── _server.md
├── _tools.json
└── fixtures/
```

Each `<tool>.md` mocks one tool, and its body is the tool result. The optional `_server.md` defines one agent that answers several tools. The optional `_tools.json` is a saved `tools/list` response that provides real descriptions and schemas. `fixtures/` holds files inserted with `{{file:fixtures/...}}`.